A chief of staff at an architecture firm has been asked for numbers on Claude usage and doesn't yet know what can be looked up. In analytics chat, available on Claude's Enterprise plan to people with analytics dashboard permissions, the fastest way to see what's available is to select one of the suggested prompts, the chips below the input box. He can also type his own question. Either way, Claude matches the question to the closest supported query and runs it against the organization's pre-aggregated usage data. Two things come back. The first is a chart, table or stat card rendered directly in the conversation, which he can expand, drill into and export. The second is a brief written summary that calls out the key trend or numbers.